**Searching a multi-language codebase before moving to Claude Opus 5.6**

A search for snake_case names misses thinking settings in several Claude SDKs. To locate thinking budgets, which Claude Opus 5.6 rejects, look for `budgetTokens` in Java and PHP and `BudgetTokens` in C# and Go. The output limit is `maxTokens` in Java and PHP, or `MaxTokens` in C# and Go. C# and Go hold the thinking configuration in `Thinking` and request summaries with `Display`, while Ruby uses `display_`. In the Messages API, these correspond to `budget_tokens`, `max_tokens`, `thinking` and `display`.